The decision framework in the comps-analysis skill, from the market-researcher plugin of Anthropic's financial-services GitHub repository, selects metrics according to the question being answered. For "Which company is undervalued?" it focuses on EV/Revenue, EV/EBITDA, P/E and Market Cap, where EV is Enterprise Value, and skips operational details and growth metrics. For "Which company is most efficient?" it focuses on Gross Margin, EBITDA Margin, FCF (free cash flow) Margin and Asset Turnover, and skips size metrics and absolute dollar amounts.